**How resource data travels from an MCP server into a prompt**

Before application code can place a server's document into a prompt for Claude, the content has to be fetched over the Model Context Protocol (MCP). The fetch has two halves. First the MCP client asks the MCP server for the resource, and then the server replies with the resource data. The client's message is named `ReadResourceRequest`, and the server's reply is named `ReadResourceResult`. Whatever data arrives in that reply can go straight into the prompt.